**Our agent triages outside pull requests. Where could malicious instructions come from, and what can I change in the setup?**

They can come from repository files, fetched web content, output from third-party tools or any other untrusted input. In a Claude Managed Agents cloud environment (beta), such a prompt injection could use the hosts that the sandbox is allowed to reach to copy files out, since allowed hosts generally accept uploads.

Two changes lower the risk. Set the `bash` tool's permission policy to `always_ask` or `auto`. Then, if the environment has no `packages` to preinstall, keep `allow_package_managers` at `false` and name only the required hosts in `allowed_hosts`, as in this Python SDK example:

```python
environment = client.beta.environments.create(
    name="pr-triage",
    config={
        "type": "cloud",
        "networking": {
            "type": "limited",
            "allowed_hosts": ["api.example.com"],
            "allow_package_managers": False,
        },
    },
)
```